**Release checklist: shipping a Claude API feature that uses thinking, tools and prompt caching**

Work through these items before launch. Each one names an area in which Anthropic documents rules for thinking on the Claude API, and each is done when someone has compared the code with those rules.

- [ ] **Display.** Thinking configuration has display defaults. Write down which default applies to the feature's requests, and confirm that the interface was built with it in mind.
- [ ] **Limits.** Using thinking brings limits that apply to the request. Check every request that the feature can build, including the uncommon ones.
- [ ] **Tool choice.** Tool choice has rules of its own when thinking and tool use are combined. If the feature sets tool choice anywhere, verify the setting against the rules for thinking with tool use.
- [ ] **Changes during a turn.** The same set of rules covers changes made while a turn is in progress. List every point at which the code alters something mid-turn, and review each.
- [ ] **Cache invalidation.** Thinking and prompt caching interact. Compare the feature's sequence of requests with the documented list of what invalidates the prompt cache when thinking is in use.
- [ ] **Progress update placement and streaming.** Progress updates are blocks, and both their position and their streaming follow documented rules. Confirm that the reader follows those rules.
- [ ] **Early stops.** Test the progress update reader with a response that stops early, since handling that case is part of reading these blocks.

Sign off an item only with a note saying which Claude model was tested.